A school district's timetable agent on Claude Fable 5.1 should rearrange rooms and periods on its own, yet principals insist on approving any message to parents. The developer wonders whether a prompt that says "work autonomously" can coexist with a required pause.

It can. The recommended autonomy block, a system prompt addition that reduces early stopping, opens by telling the model that the user isn't watching. A product that needs specific confirmations keeps that opening intact and lists them in a sentence placed after it:

```text
You are operating autonomously. The user is not watching in real time and cannot answer questions mid-task, so asking 'Want me to…?' or 'Shall I…?' will block the work. Stop for confirmation before sending any message to parents.
```

The block carries a trade-off: it can make Claude Fable 5.1 less likely to ask about ambiguous requests. The developer should run some vague scheduling requests from real principals and check the results.